The advisor tool, in beta on the Claude API, produces short guidance rather than finished work. A typical consultation with the advisor model yields 400 to 700 text tokens, which becomes 1,400 to 1,800 tokens once thinking is counted. The full final output is written by the executor, the faster and lower-cost model, at its lower rate. That division of labor is where the tool's cost savings come from.